# Primary thread versus subagent thread when async scripts outlast a stop

A Claude Managed Agents session (beta, header `managed-agents-2026-04-01`) has a primary thread and can have subagent threads. With async tools, the agent's tool calls come from scripts, which often remain open after a stop, such as a refusal or the budget, ends the turn. The two thread kinds treat those scripts differently.

| Situation | Primary thread | Subagent's thread |
| --- | --- | --- |
| Next message ends scripts | Only after an `exhausted` error from outside a model request | After any stop except the budget |
| Scripts paused over unread output after a non-budget stop | Thread normally stays `running` | Server ends the paused scripts |

**Messages that end scripts.** Both columns share three conditions. The message must arrive before the thread goes idle. A script whose only wait is on you remains open. An error raised as a thread starts to run again follows other rules.

**Paused scripts.** When no call waits on you, the primary thread holds `running` until a message or interrupt arrives. After a few hours of neither, a `session.error` event follows and the thread idles with `retries_exhausted`. One exception applies: after the stop at which a message ends scripts, the primary thread's paused scripts are ended too.

**Idle with `requires_action`.** After a non-budget stop, a subagent's thread that idles this way doesn't terminate, no later idle event carries the stop's reason, and the agent can resume once you answer or send a message.

**Removing a tool.** On the primary thread, a tools update that drops the tool of a waiting call makes the server close that call. The script receives the error and continues. The close can be deferred until the thread next runs, and a confirmation sent before then doesn't allow the call.